**Are "cannot be modified" and "bound to a different conversation" two wordings of the same Claude API thinking error?**

They are separate failures. The prefix check produces the error saying that a block is bound to a different conversation. The other is a 400 `invalid_request_error` stating that `thinking` or `redacted_thinking` blocks in the latest assistant message cannot be modified, which can occur when the blocks you send don't match what the API returned.

The distinction affects the fix. Setting `prefix_mismatch_behavior` might not clear the modified-block error, so read the message text before changing that setting. For "cannot be modified", find the block position at the start of the message (such as `messages.1.content.0`). With tool use, resend every `thinking` and `redacted_thinking` block exactly as received, including those with an empty `thinking` field.